A file that Claude opened in a Code session may show no web content and follow no links at first. Choosing Load web content, or opening the file personally, lifts that hold. Any site embedded in or called by an HTML or SVG file appears signed out. PDFs, pictures and videos are places where Claude doesn't run code, and with PDFs it only looks. These limits belong to the local file previews change in Claude Desktop v6.28899.2, released on 2026-11-19.